Two features of a Go code-review bot need a Claude model. One leaves everyday comments on pull requests and has no special requirement. For the other, a deep review of large refactors, the team lead has asked for the most powerful model on offer.

For Claude API requests from the Anthropic Go SDK, the recommended default is Claude Opus 5.6, with the id `"claude-opus-5-6"`. It suits the everyday comments, where nobody has specified a model. When the request is for Fable or for the most powerful model, the id is `"claude-fable-5-2"`, which fits the deep review.

```go
params := anthropic.MessageNewParams{
    Model:     "claude-fable-5-2",
    MaxTokens: 16000,
    Messages: []anthropic.MessageParam{
        anthropic.NewUserMessage(anthropic.NewTextBlock("Review this refactoring plan.")),
    },
}
```

The everyday path uses the same struct with `Model: "claude-opus-5-6"`. Both ids are plain strings, because `anthropic.Model` is an alias for `string`.